**`tool_result` as the reply to a call that cannot execute**

A `tool_result` content block normally carries a tool's output back to Claude. With fine-grained tool streaming on the Claude API, enabled by `eager_input_streaming: true` on a user-defined tool, it also reports failure. The API streams input without validating it, so the assembled arguments may be invalid or incomplete JSON. The application then has nothing it can run, and it sends a `tool_result` with `is_error` set to `true`. One case is handled differently: if a strict tool call's block stays open, the application leaves that call out of its next request.